**Q: Our finance lead needs to get into billing for our Claude organization. Do I really have to make her an Owner? We're on Enterprise.**

No. On Claude Enterprise plans, custom roles include admin permissions for specific administrative areas, and billing is one of them; privacy is another. You can put the billing permission in a custom role and give that role to your finance lead, so she gets access to that area without becoming an Owner. Roles are edited in Organization settings > Roles. Anthropic's changelog entry lists Enterprise as the account type for this feature.